**Telling messages apart in TypeScript (Claude Agent SDK)**

Logging tool names and spotting the final result both require sorting the stream that `query` from `@anthropic-ai/claude-agent-sdk` yields. Where Python tests against classes, the TypeScript Claude Agent SDK compares strings inside the `for await` loop:

```typescript
if (message.type === "result") {
  console.log(message.subtype);
}
if (message.type === "assistant") {
  for (const block of message.message.content) {
    if (block.type === "tool_use") console.log(block.name);
    if (block.type === "text") console.log(block.text);
  }
}
```

Messages and their content blocks are both distinguished by the same field name, `type`.